**Q: Which leftovers in an old system prompt hurt answer quality on Claude Opus 5, as opposed to just cost?**

Three patterns cost accuracy in Anthropic's support-desk evaluation, which graded 44 tickets deterministically: a thinking setting that has been retired, rules that contradict one another, and a hand-rolled scratchpad. Every test prompt was the same clean system prompt with one legacy pattern added, so each effect was measured separately. On Claude Opus 5, taking out any one of those three brought back between 7 and 11 points of accuracy. When you review prompts written for an older model such as Claude Opus 4.8, check for these three if correctness on Claude Opus 5 is your concern.